# Code Review: The Tools List of a Go Agent for Claude Managed Agents

A teammate submitted the `Tools` field below for an agent in Claude Managed Agents (beta). It belongs in `anthropic.BetaAgentNewParams` in the Go SDK.

```go
Tools: []anthropic.BetaAgentNewParamsToolUnion{
    {
        OfAgentToolset20260401: &anthropic.BetaManagedAgentsAgentToolset20260401Params{
            DefaultConfig: anthropic.BetaManagedAgentsAgentToolsetDefaultConfigParams{
                PermissionPolicy: anthropic.BetaManagedAgentsAgentToolsetDefaultConfigParamsPermissionPolicyUnion{
                    OfAuto: &anthropic.BetaManagedAgentsAutoPolicyParam{},
                },
            },
            Configs: []anthropic.BetaManagedAgentsAgentToolConfigParamsUnion{
                {OfWebFetch: &anthropic.BetaManagedAgentsWebFetchToolConfigParams{Enabled: anthropic.Bool(false)}},
                {OfWebSearch: &anthropic.BetaManagedAgentsWebSearchToolConfigParams{Enabled: anthropic.Bool(false)}},
            },
        },
    },
    {
        OfMCPToolset: &anthropic.BetaManagedAgentsMCPToolsetParams{
            MCPServerName: "github",
        },
    },
},
```

**Two toolsets in one list: approved.** The first entry is the built-in agent toolset, and the second brings in tools from an MCP (Model Context Protocol) server. A single agent may hold both kinds, each as its own union value.

**Permission policy: approved.** The default policy for the agent toolset lives under `DefaultConfig`. Pointing `OfAuto` at an empty `BetaManagedAgentsAutoPolicyParam` selects the auto policy.

**Disabled tools: approved.** `Configs` holds per-tool settings. These two entries switch off web fetch and web search by passing `anthropic.Bool(false)` to `Enabled`.

**One thing to confirm.** The diff does not show `MCPServers`. Please check that it includes an entry whose `Name` is exactly `"github"`, since `MCPServerName` must match a declared server name. If the server was registered under a different name, change one of the two strings so they agree.